A flat $300 annual tax, payable June 1, with no annual report required: that is the obligation listed in Anthropic's corporate-legal plugin for both a Delaware LLC and a Delaware LP. The statutory references differ. The LP rule points to 6 Del. C. § 17-1109, marked to be verified as current, and the LLC rule points to 6 Del. C. § 18-1107(d), marked for checking the current fee and date. The figures and citations come from the entity-compliance skill.